**The `tool_results` list in a PTC agent loop**

`tool_results` is the list in which the Claude Cookbook's agent loop for programmatic tool calling (PTC) gathers its answers. PTC is the Claude API beta (`advanced-tool-use-2025-11-20`) that lets Claude's code call tools from the code execution environment. In this Python tutorial, published November 24, 2025, the list receives one `tool_result` block for each tool call in a response and then becomes the content of a single user message. The assistant's `response.content` is appended to `messages` before that user message.

```python
messages.append({"role": "assistant", "content": response.content})
tool_results = []
# run each requested tool and add its tool_result block to tool_results
messages.append({"role": "user", "content": tool_results})
```